Thousands of product descriptions need rewriting at the online furniture shop where Priya works. Her TypeScript script loops over them with one request each, and she would rather hand the work over as a group and look it up later.

Message batches in the Anthropic TypeScript SDK fit this. They are nested under messages, at `client.messages.batches` on the SDK's `client` object. `create` submits a batch with POST /v1/messages/batches and returns a `MessageBatch`. `retrieve` takes the batch's ID first, sends GET /v1/messages/batches/{message_batch_id}, and also returns a `MessageBatch`. If Priya wants to see several batches, `list` sends GET /v1/messages/batches and returns a `MessageBatchesPage`.

```ts
client.messages.batches.create({ ...params })                   // -> MessageBatch
client.messages.batches.retrieve(messageBatchID, { ...params }) // -> MessageBatch
client.messages.batches.list({ ...params })                     // -> MessageBatchesPage
```